A nonprofit's communications officer keeps a text file of house rules and pastes it at the start of every chat with Claude in PowerPoint. When she forgets, she has to state the rules afterwards.

Claude for PowerPoint has a permanent place for those rules. She opens Settings in the add-in sidebar and writes them in the Instructions field, and they then apply to every conversation in PowerPoint. The field suits brand guidelines such as "always use one-line bullets" or "use the blue accent color for highlights", a preferred slide structure, or recurring context about her workflow. The scope stops at this one app. Instructions set in PowerPoint apply only to PowerPoint and are separate from any Instructions set in Excel or Word, so rules she wants in those add-ins have to be entered there as well.